# Worked example: counting turns and events in TypeScript

Suppose you want to see how many API calls a tool-using request takes and how many events arrive in each. The TypeScript SDK's tool runner (beta), which runs tools when Claude calls them and sends the results back, makes both numbers easy to collect once streaming is on.

**Step 1: enable streaming.** Pass `stream: true` alongside the model, token limit, messages and tools. The variable `calculateSumTool` stands for a tool defined earlier with the SDK's helpers.

**Step 2: keep one counter per loop.** A streaming runner yields a `BetaMessageStream` on each iteration, one for every turn, so the outer `for await` counts API calls. Each stream is itself iterated for events, so the inner `for await` counts those.

```typescript
const client = new Anthropic();

const runner = client.beta.messages.toolRunner({
  model: "claude-opus-5-6",
  max_tokens: 1024,
  messages: [{ role: "user", content: "What is 15 + 27?" }],
  tools: [calculateSumTool],
  stream: true
});

let turn = 0;
for await (const messageStream of runner) {
  turn++;
  let eventCount = 0;
  for await (const event of messageStream) {
    eventCount++;
  }
  console.log(`turn ${turn}: ${eventCount} events`);
  console.log("message:", await messageStream.finalMessage());
}

console.log(await runner);
```

**Step 3: read the assembled message.** `finalMessage()` belongs to the stream and has to be awaited. It gives the accumulated message for that turn alone, so there is no need to rebuild the message from individual events.

**Step 4: await the runner.** After the outer loop ends, `await runner` is the last statement of the pattern.

The program prints one "turn" line and one "message:" line per API call. Replacing `eventCount++` with real handling lets the application act on each response incrementally as it arrives.